Permissions show what a compromised or overreaching local server could have done, and they leave an incident review guessing about what really happened. Three recorded details close that gap: the server, the tool and the time. Logging them on managed machines gives an organization an audit trail of Model Context Protocol (MCP) activity from which the server's real actions can be rebuilt. The practice applies where the organization's tooling is able to log this activity.